**We're a young software startup. My understanding is that the QuickStart accounting plugin for Claude is aimed at companies at our stage, with some route to NetSuite later on. Have I got that right?**

Yes, on both counts. The Claude marketplace listing for QuickStart says that it is "Built for early-stage tech startups, with a path to NetSuite as you grow." The intended user is therefore a technology company in its early stage, and NetSuite is the system that the listing names for later growth. The areas that QuickStart says it brings into Claude include subscriptions and SaaS metrics, alongside accounting, banking and reporting.